**Q: I only prepare our board deck once a quarter. Surely a Claude skill is overkill for something that rare?**

Occasional work can still justify one. A skill, a packaged approach Claude loads when the situation arises, is worthwhile when setup means gathering multiple files or tools, explaining how they work together and coordinating different requirements. You package everything once, and it's available whenever you need it. Examples:

- **Board presentation skill:** pulls financial data, operational metrics and strategic updates into quarterly reviews.
- **Product launch skill:** follows your messaging framework, generates contracts from your templates and creates tasks in a project tracker.
- **Market analysis skill:** combines research frameworks, competitive benchmarks and regulatory context into evaluations.

Skills need Code execution and file creation turned on.